"No silent supplement" is a rule in the policy-diff skill of Anthropic's claude-for-legal repository. It applies when the text of a regulatory change is partial or ambiguous and the fuller rule isn't available from the indexed source. Claude is to stop and ask, and must not fill in from web search or model knowledge without asking. It offers four options: paste the full text, point to the primary source, search the web with results tagged `[web search — verify]`, or stop. The skill's reason is that a lawyer decides whether to accept lower-confidence sources.